An ignored instruction in Claude Code may simply never have reached Claude. Start by checking that the relevant CLAUDE.md is stored somewhere that loads for the session. Then verify which CLAUDE.md and CLAUDE.local.md files actually loaded at launch, since Claude has no view of a launch-time file that is missing. The place to look is the list under **Memory files**, shown when you run `/context all`.